**Q: New admin here. How do I get Claude Tag into Google Drive for a channel? Does it use my Google login?**

A Claude Tag connector is the agent's own credential, so it shouldn't be your login. For Google services you have two options: use a service-account key, or sign in with an account made for Claude. Either one gives the agent a single credential with access to the data the channel needs.

A connector has no setting for which folders Claude can reach inside Drive. Its reach is whatever the connected account can access, so share only the relevant folders with the dedicated Google account. A Google connector on your personal claude.ai account is separate and doesn't appear in Claude Tag's **Add a connector** dialog. Adding a connector requires the **Owner** role or the **Claude Tag Admin** permission.